Two roles need filling when a company brings its own Entra identity to the Claude Office add-in: a client that the add-in signs in as, and a resource whose audience the backend checks on incoming tokens. One app registration can cover both, which is the simplest arrangement, while two separate apps are used if company policy demands the split. The registration is single-tenant and is created through App registrations → New registration in the Entra admin center, as the claude-for-msft-365-install plugin lays out.